**Reference card: Claude Managed Agents web tool settings by name, tool and Console location**

An agent's `web_search` and `web_fetch` tools are configured through entries in the agent toolset's `configs` array, which C# and Go call `Configs`. The feature uses the beta header `managed-agents-2026-04-01`. Four settings shape what the tools return.

| Setting (Python) | Java, PHP | C#, Go | Tool | Claude Console location |
| --- | --- | --- | --- | --- |
| `allowed_domains` | `allowedDomains` | `AllowedDomains` | both | tool's row, **Built-in tools** card |
| `blocked_domains` | `blockedDomains` | `BlockedDomains` | both | tool's row, **Built-in tools** card |
| `user_location` | `userLocation` | `UserLocation` | `web_search` | **Raw** view |
| `max_content_tokens` | `maxContentTokens` | `MaxContentTokens` | `web_fetch` | **Raw** view |

The **Built-in tools** card is on the agent form, and the **Raw** view shows the agent's configuration.

With `allowed_domains`, the listed hosts are the only ones the tool can reach. With `blocked_domains`, the listed hosts are off limits to the tool. Choose one of them for an entry, never both, and keep the list to 64 domains or fewer.

`user_location` localizes search results. A Python value for a user on the US west coast is `{"type": "approximate", "country": "US", "timezone": "America/Los_Angeles"}`.

`max_content_tokens` limits the amount of a fetched page that is included in the context. It takes a positive integer such as `50_000`.

One related field lives on the environment and not on the agent: `allowed_hosts`, written `allowedHosts` in Java and PHP and `AllowedHosts` in C# and Go. It applies to the web tools in a cloud environment with `limited` networking.